**`decisionClassification` (TypeScript Agent SDK)**

`decisionClassification` is an optional field on both the allow and deny forms of `PermissionResult`, the value that a `canUseTool` permission callback returns in the TypeScript Agent SDK. It chooses the `source` value that the `tool_decision` event reports for that result. Four values are accepted. Use `"config"` when the app decides without prompting the user; that value requires Agent SDK v0.3.336 or later.

```typescript
type PermissionDecisionClassification =
 | "user_temporary"
 | "user_permanent"
 | "user_reject"
 | "config";
```